**How to archive a memory store in the Claude API, and why it is final**

A developer who wants to archive a container of agent memories on the Claude API should know first that the step is one-way, because archiving a memory store can't be undone. The action is performed with the HTTP method POST, and the URL consists of the memory stores path, the store's ID and the word `archive`. Put together, the beta endpoint is `/v1/memory_stores/{memory_store_id}/archive`, named Archive a Memory Store.